About 6 aliases is the ceiling for one batched TRES GraphQL query of DeFi positions, a limit meant to avoid timeouts. Aliasing lets a single request carry several `getStatelessWalletsPositions` calls, each labeled (`a1:`, `a2:` and so on) and each for a different combination of wallet, platform and application. One aliased call looks like this:

```graphql
a2: getStatelessWalletsPositions(walletIdentifiers: ["0x..."], platform: ETHEREUM, application: "verse") {
  walletIdentifier displayName positionType platform id
  children { symbol amount assetIdentifier fiatValue }
}
```

The batching rule comes from `tres-asset-balance-validation`, a skill in the TRES Finance plugin for Claude Code.